Calling `pushMessages()` on the beta tool runner in the Claude PHP SDK flags the runner's state as mutated, and the runner then skips its automatic append for that turn. This matters because the PHP runner has no callback for changing the `tool_result` block it generates itself. Code that needs an extra field, such as `cache_control` for prompt caching, assembles its own `tool_result` arrays (`$toolResults` below) and pushes them along with the assistant's `$message`.

```php
$runner->pushMessages(
    ['role' => 'assistant', 'content' => $message->content],
    ['role' => 'user', 'content' => $toolResults],
);
```